# Troubleshooting: Claude's Text Editor Tool requests are not carried out

Claude's Text Editor Tool gives Claude file system access and text editing abilities through tool use requests. When those requests do not lead to file operations, the following causes are worth checking in order.

**No implementation exists.** "Built-in" describes only the tool's JSON schema. Claude knows how to ask for a file to be viewed or edited, but the code that performs the operation belongs to the developer. Enabling the tool without writing a handler leaves the requests with nothing to execute them.

**The version does not match the model.** Each version string belongs to a range of Claude models, and each comes with its own tool name:

| Models | Version string | Tool name in requests |
|---|---|---|
| Claude 4 and later | `text_editor_20250728` | `str_replace_based_edit_tool` |
| Earlier Claude models | `text_editor_20250124` | `str_replace_editor` |

**The handler checks for the other version's name.** Consider a Python handler that was written for an earlier model:

```python
if tool_name == "str_replace_editor":
```

After a move to a Claude 4 model and `text_editor_20250728`, this condition is never true, because requests now carry the name `str_replace_based_edit_tool`. The reverse mismatch occurs when a handler written for Claude 4 is used with `text_editor_20250124`.

**A command has no branch.** Under `text_editor_20250728`, the implementation must handle `view`, `str_replace`, `create` and `insert`. An application that reads and edits files correctly but never produces new ones may lack its `create` branch. The older `text_editor_20250124` version also has an `undo_edit` command, so a handler for models earlier than Claude 4 has that additional command to account for.